Anthropic's access to a customer-owned Amazon S3 bucket, granted through the bucket's IAM roles, has to stay in place until the storage destination delete finishes. This applies to Enterprise Frontier Safeguards (EFS, in beta) on Claude Platform. Anthropic needs the access because it looks in the bucket first. After the delete completes, remove Anthropic's access, and then you can delete the bucket itself.